At a university research computing group, staff log in through an older SAML-based system, and the identity administrator is asked to let developers use those same accounts for Claude Code instead of handing out API keys.

The Claude apps gateway fits the goal: it is a self-hosted service where developers sign in with the corporate identity provider and the gateway holds the upstream credential. Its sign-in support has a firm boundary, however. Any OIDC-compliant identity provider works, while SAML, LDAP, and other non-OIDC authentication are not supported.

For this group, the way forward is to front the Claude apps gateway with an OIDC bridge, so that the gateway deals with OIDC. An organization whose identity provider is already OIDC-compliant has no need for a bridge.